Mid-morning, an accounts manager sees a banner in Claude saying her connectors couldn't load. Her administrator, reading the screenshot, asks a pointed question: while permissions are unavailable, could a tool he blocked slip through and act on Jira?

It can't. On Claude Enterprise plans, when custom-role connector permissions briefly fail to load, Claude shows a banner reporting that connectors couldn't load and offers a retry. During that window access fails toward denying, never toward granting. No blocked tool ever reaches the connected service.

For the accounts manager, the step to take is to use the retry in the banner. The administrator doesn't need to change any role on the Connectors tab or tighten the organization-wide tool policy in response, since the blocks he set still hold while the permissions are loading.